`environment.ID` is the identifier of a Claude Managed Agents environment created with the Anthropic Go SDK, and its value begins with `env_`. It is read from the first result of `client.Beta.Environments.New`, whose first argument is a context and whose second result is an error to check.

```go
ctx := context.Background()

// params is an anthropic.BetaEnvironmentNewParams value
environment, err := client.Beta.Environments.New(ctx, params)
if err != nil {
    panic(err)
}
fmt.Println(environment.ID) // env_...
```